# Decision Guide: How Prosper Global Vetted a Model for Sensitive Feedback

Prosper Global, a global humanitarian organization, needed a model to help triage reports in CARM (Community Accountability Reporting Mechanism), its community feedback system. Because triage could touch safeguarding, its first questions concerned "data, responsibility and control" rather than speed, according to Nayid Orozco, its AI Solutions and Delivery Manager. The questions below restate the criteria it applied.

**Will the provider train on the data, and how long does it keep inputs?** Prosper Global required no training on its data and the shortest possible retention window. Anthropic's commercial terms met both requirements.

**Can the provider show certifications rather than promises?** Orozco said the commercial terms, together with ISO 27001, ISO 42001, and SOC 2 certifications, "are what let us even start the conversation."

**What would rule a model out?** Orozco named two disqualifiers: any ambiguity on data use, and any sign that the model would confidently invent things on sensitive content.

**Does the output hold up on real cases?** The team checked outputs instead of taking them on trust. A CARM colleague ran 20 real feedback cases through Claude, graded against the team's standard guidance, and Claude matched the original human severity grades about 75% of the time.

**Can the organization complete the review with the staff it has?** Prosper Global uses the Claude Enterprise interface for day-to-day work and the Claude API for production work such as automated grading, both covered by one set of commercial terms and one Data Processing Agreement. It filled in its vendor security forms and a formal privacy impact assessment from Anthropic's published documentation. Orozco said that for a nonprofit without a large procurement or security team, this consolidation "genuinely shortened the review."